On match days, a sports statistics company runs many agents at once, each following a different game. A data engineer wants them all to record lessons in one shared place, but she has seen parallel processes clobber each other's work before and fears the same here.

Memory in Claude Managed Agents covers this case. Memories are files kept in a store, and a store can be shared across multiple agents. Anthropic states that multiple agents can work concurrently against the same store without overwriting each other. Her agents could therefore use a single store at the same time, provided their access scope allows writes, since a store may also be read-only. If she needs to see who contributed what, the audit log tracks all changes and shows which agent and session a memory came from. The feature was released in public beta.